`bootstrap response failed validation`, when it appears inside a `no credential configured for provider "gateway"` message, tells you that Claude Desktop on third-party (3P) gets its configuration from a bootstrap server and that the response lacks `inferenceCredentialKind: "interactive"`. Return that key in the bootstrap server's response, then quit and reopen Claude Desktop. Adding a copy of the key to the managed profile has no effect in this setup.